**I thought server tools always ran inside the same API request. Why would one come back unexecuted?**

That belief has an exception. Claude can call a server tool, such as web search, and a client tool (one that your code runs) in the same group of parallel tool calls. In that case the Claude API returns `stop_reason: "tool_use"` without running the server tool, so that you can run the client tools first.

For example, a response might hold a `server_tool_use` block for `web_search` next to a `tool_use` block for your `run_command` tool. Run `run_command` and send back its `tool_result`, and the API then runs the waiting search. The stop reason here is `tool_use`, not `pause_turn`. With Resumable Messages (beta) enabled, follow that feature's steps for `tool_use` instead.